**How to set up and use the Qodo plugin in Claude Code**

The Qodo plugin connects Claude Code to Qodo's code quality platform through two skills, qodo-get-rules and qodo-pr-resolver. These steps cover configuration and a typical coding task.

**1. Get an API key.** The plugin requires a Qodo API key, which can be obtained at app.qodo.ai.

**2. Configure the key.** The key belongs in this file:

```
~/.qodo/config.json
```

**3. Load the coding standards.** Before starting a coding task, run:

```
/qodo-get-rules
```

This command loads the coding standards that are relevant to the task. The qodo-get-rules skill also triggers automatically during code generation and refactoring, so the manual command is one of two ways in which the rules arrive.

**4. Read the severity levels.** Rules come back with a severity level of error, warning, or recommendation. These levels show which rules are strict requirements and which are advisory.

**5. Pull in review comments.** To work through Qodo's feedback on the current branch's pull request, run:

```
/qodo-pr-resolver
```

The qodo-pr-resolver skill fetches the AI-generated review comments that Qodo has made on that pull request.

**6. Choose how to fix the issues.** Interactive mode goes through the issues one by one, while batch mode fixes them all at once.